A developer setting up automated ad review is unsure where to draw the line. "Does it show a price?" has a clear answer, while "Is it too wordy?" takes an opinion, and he wants to control how much opinion enters the system.

In the Claude Cookbook guide "Content policy enforcement with Claude", he draws that line in the extraction schema, which he writes himself. The schema is the contract between Claude, which fills in the fields, and the model-free rule engine, which reads them. It is the complete set of facts that can be known about a piece of content. It mixes objective facts with bounded judgments, as two fields from the Python notebook's 17-field ad schema show:

```
price_or_rate_shown   boolean
text_coverage         enum[low, medium, high]
```

The first is an objective fact. The second permits judgment, but only among three values.